When a champion moves to a new company, the Common Room plugin for Claude can score that company against the user's ideal customer profile (ICP). Such moves are one of the changes picked up since the last check, alongside intent spikes, newly engaging people and buyers who left. The `watchlist` skill runs this sweep over accounts and champions, ranks the items to act on and passes follow-up to research, outreach or Contact Actions. According to the plugin's README, the skill suits scheduled runs.